`POST /v1/agents/{id}` without a `version` value performs no conflict check in Claude Managed Agents. The update to the agent is applied unconditionally, whatever the agent's current version happens to be. When two such updates run concurrently, the most recent one replaces the other silently, and neither caller receives an error. A caller that wants a 409 on a stale edit must supply the agent's current `version` with the request.